**How much each user spent on each product in a month**

A Claude Enterprise script in Python that read `row.actor.user_id` and `row.amount` from the legacy `user_cost_report.list` can gain a product breakdown by migrating. The field paths move: the user is at `row.group.actor`, the product at `row.group.product`, and the figure at `row.cost.amount`. Confirm that the actor exists and has type `user_actor` before reading `user_id`. The replacement call is `cost.list` in the beta Usage and Cost Analytics API:

```python
import anthropic

client = anthropic.Anthropic()

for row in client.beta.organization.analytics.cost.list(
    starting_at="2026-09-01T00:00:00Z",
    ending_at="2026-10-01T00:00:00Z",
    actor_types=["user_actor"],
    group_by=["actor", "product"],
    limit=100,
):
    if row.group.actor is not None and row.group.actor.type == "user_actor":
        print(row.group.actor.user_id, row.group.product, row.cost.amount)
```